A language learning startup runs on Claude Models on Google Cloud (Google managed) and wants daily reading exercises drawn from current news. A teammate has shared a snippet that uses `web_search_20260318`, and the developer wonders whether it applies to their setup.

It needs a different version. On the Google managed offering, Claude's web search tool is supported in the Messages API on all models, but only as the basic tool, `web_search_20250305`. That version still gives Claude real-time web content with citations to its sources.

What the team goes without is dynamic filtering, introduced in `web_search_20260209`, where Claude writes and runs code to keep only relevant results before they enter the context window. It is not available on this platform. The developer should add a `web_search` tool to the request's `tools` using `web_search_20250305` and design the exercises around basic search.